An uploaded file can persist even though its project, or the project's version of the file, has been deleted. The reason is duplication: a project in claude.ai's new projects experience keeps a separate copy of anything a user attaches to one of its messages. Removing that copy, or the project holding it, may leave the user's upload in place. This applies to Delete file and Delete project in the Compliance API for Claude Enterprise.